**Q: What turn and spend limits does the Claude Cookbook scheduled repository reviewer use? Same for every run?**

No, resumed follow-ups get tighter caps than the baseline. The first run, a full baseline review, gets 20 max turns and a $0.25 budget. Follow-up runs, which resume the previous run's session, get 14 max turns and a $0.20 budget. The Python recipe defines them as constants for the Claude Agent SDK's `max_turns` and `max_budget_usd` options:

```python
FIRST_RUN_BUDGET_USD = 0.25
FOLLOW_UP_BUDGET_USD = 0.20
FIRST_RUN_MAX_TURNS = 20
FOLLOW_UP_MAX_TURNS = 14
```

The follow-up budget applies whenever a session id is being resumed. A run stops once spend has already exceeded its budget, so a cycle can end above $0.25 or $0.20.